A custom verifier for the Access Transparency log (beta, Compliance API) has two requirements to meet before February 5, 2027. First, it must accept a checkpoint, the log's signed commitment to its entries, that carries more than one signature line. Second, when reading keys from `GET /v1/compliance/transparency_log/keys`, it must skip any key whose `algorithm` it does not support, and do so before parsing that key's `verifier_key` string.